Marcus is adding server logos to his mobile Model Context Protocol (MCP) client and has time for only a few image decoders before the release. He needs to know which formats cannot be skipped.

MCP proposal SEP-973 (created 2025-07-15, status Final) sets two tiers for clients that support rendering icons. Such clients MUST support at least `image/png` and `image/jpeg` (and `image/jpg`), which are safe and universally compatible. They SHOULD also support `image/svg+xml`, which is scalable but requires security precautions, and `image/webp`, a modern and efficient format. Marcus ships PNG and JPEG first, accepting both JPEG spellings, then schedules WebP and SVG. For SVG he budgets extra work, because consumers MUST take appropriate precautions with files that can contain executable JavaScript. He verifies the list against the current MCP specification, which is authoritative over the proposal.